**Having an agent write your API code**

A developer who is building on the Claude API can have an agent write the code, then review the result. That review depends on recognizing good code, so an understanding of requests, the agent loop and tools still matters. The agent in this workflow is Claude Code itself, and the Claude Platform 101 course gives the topic a lesson of its own.